List chats, the Compliance API endpoint that pages through Claude Enterprise chat metadata, returns each chat's user-set tags in a `tags` object. If the API can't read the tags of even one chat, the whole page of results fails with a 503 error. Get chat messages returns a 503 in the same situation for the chat it was asked about. Retry the request with backoff.